**Running a Claude Code skill in a forked sub-agent**

To have a skill or slash command execute in a forked sub-agent context, an author writes `context: fork` in the skill's frontmatter. Choosing which agent type carries out the skill is the job of the `agent` field. For cleaner declarations, the `allowed-tools` field in frontmatter can be written as a YAML-style list. Claude Code 2.1.0 is the version that added all three capabilities.